Porting an older Claude reporting script from a Console organization to a cloud platform can remove the endpoints it depends on. On Claude Models on Google Cloud (Anthropic managed), its token call survives and its spend call does not, because only the legacy usage report exists there. On Claude Platform on AWS, both calls are gone. Only Console organizations among these three keep the full legacy Admin API pair, `GET /v1/organizations/usage_report/messages` and `GET /v1/organizations/cost_report`. The beta Usage and Cost Analytics endpoints work on both cloud platforms.